Whenever Chidi, a support team lead, wants Claude Desktop to read a Teams channel, the conversation stalls on an identifier that he doesn't know. He would like Claude to work out which team and channel he means.

The channel-message tools of the local Microsoft 365 connector take IDs, and two optional read scopes supply them. `Team.ReadBasic.All` and `Channel.ReadBasic.All` let the connector list the user's teams and their channels, through the tools `teams_list_teams` and `teams_list_channels`. Neither scope is in the standard read set. Chidi's administrator adds them to the `scope` field of the connector's `managedMcpServers` entry, also lists the standard scopes to keep, and has them consented on the app registration. Listing a channel's messages needs a further scope, `ChannelMessage.Read.All`, which requires tenant-admin consent in Microsoft Entra before it is listed.